**Specification: preflight checks for a Resumable Messages gateway on Google Cloud**

This gateway validates outgoing requests that enable Resumable Messages, the beta feature (header `resumption-2026-10-08`) that continues a stopped turn with a resumption token. Checks depend on which Google Cloud offering receives the request.

**Check A: timeout range. Target: Claude Models on Google Cloud (Anthropic managed).**

```python
def check_timeout(body):
    value = body.get("server_timeout_minutes")
    return isinstance(value, int) and 15 <= value <= 29
```

`server_timeout_minutes` sets how long the API works on a request. Its general ceiling is 60, which is also the default timeout, so an omitted field fails this check. The gateway caps it at 29 because the platform can end a request after 30 minutes, and such a request returns no token. Staying within 15 to 29 gives the turn the opportunity to pause beforehand.

**Check B: key order. Target: Claude Models on Google Cloud (Google managed), prompt caching in use.**

```python
def check_order(body, changing_fields):
    keys = list(body)
    later = {"resumption", *changing_fields}
    return all(keys.index("messages") < keys.index(k) for k in later if k in body)
```

`changing_fields` lists the top-level fields that vary during the turn, for example `stream` or `max_tokens`. Run this check on all request bodies of the turn, with no exemption for the opening request.

**Check C: constant output limit. Same target and condition as B.**

When the caller uses the Python, Go, Java, or PHP SDK, skip Check B. Instead, record `max_tokens` from the first request and reject any later request in the turn that carries a different number. Callers outside these four SDKs remain under Check B.